Claude's live-editing pane shows a Google Docs, Sheets, or Slides file next to the conversation. It works on Claude on the web in Chrome, and on Claude Desktop when the built-in browser is turned on. Each file that Claude creates or edits appears as a card in the chat, and selecting the card opens the file in the pane. Where the pane isn't available, "Open in Google" on the card opens the file in the user's regular browser.